A network engineer at a transit agency routes web traffic through a proxy server that her team runs. On the laptops where Claude Code connects to Claude for Government (early access, version 2.1.336 or later), developers have been typing proxy addresses into their own shell profiles, with uneven results.

She can set the proxy once in Claude Code's managed settings, the administrator-deployed configuration on each device. In the `env` block, beside the required variables, she adds `HTTPS_PROXY` and `HTTP_PROXY` with the proxy's address and `NO_PROXY` with her bypass list. Each goes in under both its uppercase and lowercase name, and the bypass list must keep `localhost`, `127.0.0.1`, and `::1`.

```json
"HTTPS_PROXY": "http://proxy.example.corp:8080",
"https_proxy": "http://proxy.example.corp:8080",
"HTTP_PROXY": "http://proxy.example.corp:8080",
"http_proxy": "http://proxy.example.corp:8080",
"NO_PROXY": "<bypass list>",
"no_proxy": "<bypass list>"
```

Claude Code then uses that proxy wherever the device connects from, and it replaces any other proxy setting on the device.